**Two failures with one symptom: seven-second sessions in the long-horizon coding agent demo**

The archived repository anthropics/riv2025-long-horizon-coding-agent-demo, built for the AWS re:Invent 2025 demo, documents in LEARNINGS.md two separate faults that ended a session in about 7 seconds. In both, the outer monitoring loop in `bedrock_entrypoint.py` called `release_github_issue()` and the GitHub issue received the `agent-complete` label. They differ in what happened to `claude_code.py`, the subprocess that the loop watches.

| | Missing prompts | Stale state file |
|---|---|---|
| Condition | `PROJECT_ROOT` unset, and no `prompts/` committed in the target repo | `generated-app/agent_state.json` left over from an earlier session |
| Subprocess | `SessionManager.get_project_prompts_dir()` raised `FileNotFoundError`, and `main()` returned with exit code 0 | It found "pause", entered `_handle_pause_mode()` and blocked |
| What the loop saw | An exited subprocess | "pause", read after a 5-second startup delay |

The missing-prompts failure, which produced no code, came from a path lookup. `claude_code.py` locates `prompts/<project_name>/` through `current_dir = os.environ.get('PROJECT_ROOT', os.getcwd())`. As a spawned subprocess, its working directory is the cloned target repo, such as `/app/workspace/agent-runtime`, so with the variable unset it looked for prompts there.

The stale-state failure came from persistence and affected re-runs. Writing `desired_state: "pause"` to `generated-app/agent_state.json` is how `claude_code.py` reports that a session finished normally. The file sits on EFS, the storage at `/app/workspace/agent-runtime`, which keeps its contents when the container restarts. Because `git pull` does not remove untracked files, the next session started with the previous session's completion signal still in place.